The lead-triage skill from Anthropic's Small Business plugin directs Claude to fetch the owner's Calendar for the next two business days before it proposes any time slot. Only windows with no existing events within a ±15-minute buffer may be suggested. If no free window turns up, Claude is to say so and offer to look further out. The skill's reasoning is that proposing a time when the owner is already booked erodes trust immediately.